The signature of `client.files().upload(...)` in the Anthropic Java SDK pairs one input class with one output class. It accepts a `com.anthropic.models.files.FileUploadParams`, which describes the file going to the Claude Files API. It returns a `com.anthropic.models.files.FileMetadata`, which exposes `id()` and `expiresAt()`. SDK 2.56.0 or later is needed to call it with no beta header.

```java
FileUploadParams params = FileUploadParams.builder()
    .file(Paths.get("/path/to/doc.pdf"))
    .build();
FileMetadata meta = client.files().upload(params);
```